**Claude Code's 300-second wait on requests without streaming**

By default, Claude Code waits 300 seconds for the reply to a request sent without streaming, and a reply that takes longer fails. This matters behind a Claude apps gateway on an upstream other than `provider: anthropic`, where Claude Code falls back to non-streaming requests after ending a stream during long thinking. An operator who sees `504` errors might extend the proxy's limit and change nothing else, but slow replies then fail on Claude Code's side. For that reason, a longer proxy timeout is not a fix by itself.